The last piece missing from a coffee subscription company's setup is the entry point. Its developer has a decorated Python function, `get_order_status`, and needs a process that runs it when the agent asks.

For Claude Managed Agents (beta) self-hosted sandboxes, that process is the SDK worker. Import `EnvironmentWorker` from `anthropic.lib.environments`, read the environment ID from `ANTHROPIC_ENVIRONMENT_ID`, and await `.run()`:

```python
import asyncio
import os
from anthropic import AsyncAnthropic
from anthropic.lib.environments import EnvironmentWorker
from anthropic.lib.tools.agent_toolset import beta_agent_toolset_20260401

async def main() -> None:
    environment_key = os.environ["ANTHROPIC_ENVIRONMENT_KEY"]
    environment_id = os.environ["ANTHROPIC_ENVIRONMENT_ID"]
    async with AsyncAnthropic(auth_token=environment_key) as client:
        await EnvironmentWorker(
            client,
            environment_id=environment_id,
            environment_key=environment_key,
            workdir="/workspace",
            tools=lambda env: [*beta_agent_toolset_20260401(env), get_order_status],
        ).run()

asyncio.run(main())
```

The `tools` factory serves the built-in toolset plus the company's custom tool, meaning the function its own code runs. The directory passed as `workdir`, `/workspace` here, must exist before the worker starts, so create it first.